Collaborators on a Claude project come back from the Claude Compliance API in chronological order of their grants, with users, groups and organization-level grants together in one `data` array. Grants made at an identical time still have a defined order, decided by the underlying role-assignment UUID. In the List project collaborators response, the field that drives this chronological ordering is `granted_at`.